An estate-sale cataloguing service has a lead agent on Claude Haiku 5.5 that hands furniture, books and ceramics to subagents on Claude Sonnet 5. When the family decides that the piano stays, the app wants to add that rule mid-session. The developer has two questions: will the subagents' model block it, and will the subagents receive it?

The answer to both is no. In Claude Managed Agents, the rule goes in a `system.message` event, which appends system-level context, and that event lands on the primary thread only. The support check therefore looks at the agent's primary model and ignores subagent models.

Claude Haiku 5.5 supports the event, so it is accepted even though Claude Sonnet 5 lacks support. With the roles reversed and Claude Sonnet 5 as the primary model, it would be rejected with `model_does_not_support_mid_conversation_system`. The service shouldn't count on the event itself to reach subagent threads.